**First step when `mcp-publisher login dns` or `login http` fails**

`mcp-publisher login dns` and `mcp-publisher login http` are the domain-based login commands for the official MCP Registry (in preview). Both depend on a published proof record of the form `v=MCPv1; k=...; p=...`, held in a DNS TXT record or in the `/.well-known/mcp-registry-auth` file. When either command fails, inspect that record before swapping keys or trying again. Read the Registry's detailed error too, since a fetch failure and a signature mismatch come from different causes.